**If I give Claude my design inspiration pics, do I just get a paragraph of advice back?**

When you ask for a spreadsheet, Claude produces one that consolidates the research, and you can edit it as needed. It holds style definitions, material options by category, price comparisons, and direct links.

In Claude Academy's kitchen renovation example, the result was a workbook with 4 sheets: Style Guide, Material Database, Three Complete Packages, and Investment Strategy & ROI. In that example, the database listed 22 curated options, and the packages were Budget ($8,540), Mid-Range ($24,313), and Premium ($37,748). The final sheet held financial projections with formulas.